After a workspace is added to a telemetry destination's list in the Claude API, a 200 response describes the list entry. In the example response, the JSON holds a `created_at` timestamp such as `"2019-12-27T18:11:19.117Z"`, the `telemetry_destination_id`, the `workspace_id`, and this type marker:

```json
"type": "telemetry_destination_workspace"
```

That entry is a `BetaTelemetryDestinationWorkspace` object, the return type of the beta Add a Telemetry Destination Workspace endpoint.